**An API key per customer, or something else?**

*Asked by a backend developer:* My assumption was that Anthropic works out which Enterprise Frontier Safeguards (EFS) customer we're serving from the credential we call the Claude API with. A colleague says there's a header. Who's right?

*Answer:* Your colleague is. A platform offering EFS attributes traffic by sending the onboarded customer's user profile ID, and it does so on every request for that customer:

```
anthropic-user-profile-id: <the customer's user profile ID>
```

The user profile is the record Anthropic approved for EFS during onboarding, so store its ID with your customer record and look it up per request. Your own use of Claude follows a different rule: those requests go through your internal organization and carry no user profile ID.